**Briefing: the Admin API for project tags in Claude Enterprise**

*What was announced.* On Dec 10, 2026, Anthropic posted an entry to the claude.com changelog titled "Admin API for project tags is now available." The entry announced that the capability was available in beta for eligible Claude Enterprise organizations. It was filed under the product Claude, the department IT and admins, and the account type Enterprise.

*What it does.* A project tag is a label set on a claude.ai project for reporting purposes. Through the Admin API, an organization can set these tags from its own systems. Usage and cost reports then group by the codes that the organization already tracks.

*Who it is for.* The intended users are IT teams and admins at Claude Enterprise organizations that charge Claude spend back internally or to clients. Anthropic named two kinds of code as examples: cost centers and client-matter numbers. An organization that works this way can have its own systems tag claude.ai projects, so that nobody has to apply the tags by hand.

*Conditions.* Two limits applied as of the Dec 10, 2026 announcement. The feature was a beta release, and access was for eligible Claude Enterprise organizations.